**Q: A colleague told me Claude Cowork notices when a request turns into programming and suggests switching tools. Does it really do that?**

Your colleague is right. According to Anthropic's Claude Cowork Product Guide, Claude Cowork itself will offer to launch a Claude Code session when it detects a coding task. This fits the way the guide divides work between the products. Claude Cowork is best for file-and-context work across tools, while production code across a repo should be handed off to Claude Code. The guide describes the behavior as an offer to launch the session, and the condition that prompts it is Claude Cowork detecting a coding task.